Reaching a location through a junction, a link, an 8.3 short name or different letter case does not change how Anthropic Sandbox Runtime (srt) ranks filesystem rules on Windows, because the comparison uses each path as it resolves on disk. UNC paths (of the `\\server\share` form) are instead compared by spelling, regardless of case. This is how srt decides whether one allow or deny entry is "beneath" another.